**Questions and answers on the Freshservice plugin for Claude**

*What can a user do with tickets and incidents?*
The plugin's Claude marketplace listing says that users can browse, create and update tickets, incidents and service requests in Freshservice while staying inside their conversation with Claude.

*How are requests phrased?*
In natural language. The listing gives four things that a user can do this way: fetch asset details, check ticket statuses, assign agents and automate routine IT workflows.

*How does the listing characterize the plugin?*
It invites users to make Freshservice a native part of their AI workflow and calls it "an intelligent IT service management agent that helps your team resolve issues faster and keep operations running smoothly." That description is the listing's own claim.

*Does the plugin reach solution articles?*
Yes. Six of its tools, the named operations shown on the listing, deal with solution articles and solution categories. Two refer to categories: `fetchSolutionCategories` and `fetchSolutionCategory`. Four refer to articles: `fetchSolutionArticles`, `fetchSolutionArticleSearch`, `createSolutionArticle` and `updateSolutionArticle`.

*Are the category tools and the article tools parallel?*
No. Both solution category tools begin with `fetch`, while the solution article tools include a search, a `create` tool and an `update` tool.